**For consistency, I planned to put a single `await` in front of every `client.files` call in Claude's TypeScript SDK. Is that the right pattern for all of them?**

It fits three of the four management calls of the Files API. `retrieveMetadata`, `delete` and `download` each act on one file and take a plain `await`. The exception is `client.files.list()`, which you consume with a `for await...of` loop that hands you one file per iteration.

```typescript
const id = "file_011CNha8iCJcU1wXNR6q4V8w";

const meta = await client.files.retrieveMetadata(id);
const response = await client.files.download(id);
await client.files.delete(id);

for await (const f of client.files.list()) {
  console.log(f.id);
}
```

Here `client` is `new Anthropic()` from `@anthropic-ai/sdk` 0.119.0 or later, with no beta header. The Files API isn't offered on Amazon Bedrock or Google Vertex AI.